**Design note: where the safety boundary sits for a Claude desktop agent**

*Context.* The agent uses the computer toolset, a beta class in the Claude Python and TypeScript SDKs. Our driver operates the desktop, and our `confirm` callable approves or refuses calls.

*Threat.* Claude's next move is steered by what appears on screen. A page or a notification may try to redirect typing to another window or provoke an action with real consequences. We treat all displayed content as untrusted, window titles and clipboard text included, and our code neither runs it nor passes it along without a check.

*What the SDK contributes.* Among the five safety steps, it applies one: gating actions that have real effects, by way of `confirm`. It never asks a person itself. Approved calls run, and if no `confirm` is supplied, all calls run, down to every click. Implemented tools are active by default.

*Limit of that gate.* `confirm` sees a tool name and input but no screen, so it cannot recognize a `left_click` as a purchase from the display. We pick the tools that need approval by reviewing which applications are reachable on the desktop.

*What we own.* Isolation, keeping terminals and launchers off the desktop, input refusal, and distrust of screen content fall to our driver and deployment. Accordingly, for anything beyond a throwaway machine:

- Every session gets its own minimal-privilege container or VM.
- The environment holds no credentials and mounts nothing from the host.
- Installed applications are limited to what the task uses.
- The process that calls the Claude API runs outside the container or VM.